**Q: Voyado Customer Engagement plugin for Claude: how many tools, and what are they called?**

Three. The Claude marketplace page for the Voyado Customer Engagement plugin lists these tools:

- FindDataTool
- RunDataTool
- SuggestImprovementTool

Each name is written as a single word ending in "Tool". The plugin as a whole is described in the marketplace as a way to access, analyze and build with your Voyado Customer Engagement data, including asking questions about it, analyzing performance, and building dashboards, summaries and briefs. The listing also says that the plugin includes an optional tool for sending improvement suggestions to Voyado.